**Q: Did Syracuse University really give Claude to everybody on campus, or was it limited to a few departments?**

It went to everybody. According to Anthropic's Claude Enterprise case study, Syracuse University, a private research university in New York with more than 20,000 students, gave a Claude license to every student, faculty member, and staff member in October 2025. The move was part of a university-wide digital transformation.

Two efforts ran side by side. The university concentrated on training, governance, and bringing AI into the classroom. Meanwhile, its data and AI team started building custom applications on Claude's models and connecting them to institutional data, with the aim of supporting advising, fundraising, and operations.